"Why does it matter where I post?" asked Lena, a volunteer who had dropped a bug report, a roadmap idea and a possible vulnerability into the same chat thread of the Model Context Protocol (MCP) community.

SEP-994, the MCP process proposal on shared communication practices created on 2025-07-17, explains why a growing community needs clear guidelines, and gives four reasons. Consistency means every contributor knows where and how to communicate. Transparency means project decisions are visible and accessible. Efficiency means each discussion is directed to the channel that suits it best. Security means sensitive issues are handled through proper processes. Lena's single thread worked against the efficiency goal, since three different topics belonged in different places, and against the security goal, since the possible vulnerability needed its own process.